**Q: I can pre-approve MCP tools for a Claude Code plugin command in its frontmatter, and a wildcard works too, though it's discouraged. True?**

True. A command pre-allows Model Context Protocol (MCP) tools by listing their full names in the `allowed-tools` field of its frontmatter, as in this example from the mcp-integration skill in Anthropic's plugin-dev toolkit:

```markdown
---
allowed-tools: [
  "mcp__plugin_asana_asana__asana_create_task",
  "mcp__plugin_asana_asana__asana_search_tasks"
]
---
```

A wildcard is also possible:

```markdown
---
allowed-tools: ["mcp__plugin_asana_asana__*"]
---
```

The skill labels the wildcard form "use sparingly". Its stated best practice is to pre-allow specific tools rather than wildcards, and the reason it gives is security.